Message threads, a feature of Anthropic's Messages API, changes what an agent transmits on each turn. The agent sends its conversation once, and afterward it sends only what is new since the last turn. It no longer needs to resend the full conversation history with every request. Anthropic describes the result as reduced latency for long-running sessions.